To name a default model for a seat tier in Claude for Government, and to have members always start with it, admins got two controls in release 2026.10.14.1. Both appear in the seat tier create and update activities that the Compliance API returns. The first is the **Default model** setting. The second is its **Always start with the default model** option, which requires Claude Desktop version 2.110.0 or newer.